`worktree.bgIsolation` and `worktree.location` are two sub-keys of the Claude Code `worktree` setting, and their scopes differ. `worktree.bgIsolation` can let background sessions edit the working copy without a git worktree, and it goes in any settings file: user, project, local or managed. `worktree.location` chooses where Desktop SSH sessions create their worktrees on a remote machine. That second key has the User scope, so it works only in `~/.claude/settings.json`.